**What to test in a data pipeline**

Three checks make up the recommendation for a data pipeline in Anthropic's Engineering plugin. The first concerns input validation, and the second concerns whether the pipeline's transformations are correct. The third is idempotency, the property that running something again produces the same outcome as a single run. These checks appear as the "Data pipelines" entry in the plugin's testing-strategy skill, whose purpose is to design test strategies and test plans.